To let Claude put files from a connected folder into a design or deck without a prompt each time, a user of Claude Desktop on third-party (3P) picks **Allow for this task** on the approval. Saves get this folder coverage in 20.10192.0 or later, provided that Claude can read the file in that task without asking. Uploads get it in 20.12914.0 or later, when attached files also come under both choices. Prompts remain for a connected-folder file whose name suggests passwords or keys, for some similarly named attachments like `.env`, and whenever a hook could run on a file read.